**Q: When `--profile` is on the command line, in what order does `ant` decide the API host?**

With the latest `ant`, and with no key or token piped to the command, Claude API requests made with `--profile` use the first of these that exists:

1. The `--base-url` flag, if you pass it.
2. The profile's own `base_url` setting.
3. `https://api.anthropic.com`.

`ANTHROPIC_BASE_URL` isn't on the list, because requests ignore it once `--profile` is passed. If a profile should always talk to a particular host, store the host in the profile, since `base_url` is one of the keys that `ant profile set` can write:

```bash
ant profile set base_url https://api.example.com --profile other-ws
```